`login.microsoftonline.com` provides Microsoft Entra ID sign-in via Nested App Auth for the Claude for M365 add-in. Third-party platform (3P) deployments, which send inference to an LLM gateway, Amazon Bedrock, Vertex AI, or Microsoft Foundry, always require it; there it reads admin config and issues tokens. Anthropic API (1P) deployments, which use Claude accounts, require it only for Outlook, to obtain the Microsoft Graph token. `graph.microsoft.com`, the Microsoft Graph mailbox and calendar API, is needed for Outlook in both configurations.